A team lead at a design studio is deciding whether a course is worth his staff's time. He wants the overview, the goals, and the list of lessons before anyone commits, and he would also like to preview the quiz questions.

Claude can fetch the overview with `get_content`, a read-only tool in the Claude Academy connector for Anthropic's free learning site. For a course, `get_content` returns the summary, the objectives, and the lesson list, which is what he needs to judge it. For other items, it returns that one item's text. The quiz preview won't work, however. Quizzes don't return their full text through `get_content`, and neither do members-only lessons, so Claude can't hand him the complete contents of either one.